Wen, an independent app developer, wrote her own list of things that Claude Code's auto mode may allow. Reviewing her settings, she sees that her `autoMode.allow` list has no `"$defaults"` entry, and she wonders whether she has dropped the built-in rule that concerns scheduled-task prompts.

That depends on her version. Claude Code 2.1.316 changed auto mode so that an `autoMode.allow` list without `"$defaults"` no longer removes the built-in rule on scheduled-task prompts. Before the change, a list without that entry removed the rule.

On 2.1.316, then, Wen's custom list leaves that rule in place even though it omits `"$defaults"`. The change names this one rule, the built-in rule on scheduled-task prompts.